Resending the same body does not fix an IP allowlist write that was built on an outdated read. The remedy is to fetch the list anew, redo the edit on top of it and submit that result. The rejected request saved nothing. The Claude Admin API (beta) rejects such a write when its `ip_ranges_version` differs from the stored list's version and the write would alter the list, and `POST /v1/organizations/ip_allowlist` signals this with status 409.